**Q: Do organization-wide plugin tool permissions still matter for someone who gets marketplaces from more than one group policy?**

Sometimes, and only for some servers. In the Enterprise Admin Console for Claude Desktop 3P, tool permissions are set under **Organization plugin settings**. For a user who gets plugin marketplaces from several permission policies, the permissions in all of their policies apply. The organization-wide permissions join them if one of the policies that supplies marketplaces leaves **Organization plugin settings** unset. Even then, the organization-wide permissions cover only servers for which none of the user's policies sets permissions. A server that any of the user's policies covers follows the highest-ranked such policy instead.